Model pricing is where the rates for Resumable Messages requests are listed. Each request of a resumed turn that the API serves is billed, and the rates are those of the model, so a developer running a turn on `claude-opus-5-5` looks up the entry for that model. On a cloud platform, cloud platform pricing is the place to check instead. Resumable Messages, which continues a paused Claude turn over further requests, is a beta feature.